**Opus, Sonnet and Haiku: the job of each in a cost-aware setup**

Opus (`claude-opus-5-6`) is the default on the Claude API and is meant for most tasks. Sonnet (`claude-sonnet-5-6`) is the choice for production workloads that run at high volume. Haiku (`claude-haiku-5-5`) has the narrowest remit: it is used only when a task is both simple and speed-critical. The selection is made through the `model` argument, shown here with the default in the Python SDK:

```python
response = client.messages.create(
    model="claude-opus-5-6",
    max_tokens=16000,
    messages=[{"role": "user", "content": "Explain quantum computing"}]
)
```